Lena owns a customer help widget with a tight response-time target. She wants better retrieval, but she rejected an earlier proposal because it added work to every user's search.

Contextual Embeddings, described in the Claude Cookbook contextual retrieval guide (September 13, 2024), fit that constraint. With this technique Claude writes a short description placing each chunk within its document, and the chunk is embedded with that description. The contextualization happens once, at ingestion time, while the vector database is being built. It is not repeated for each query.

Techniques like HyDE (hypothetical document embeddings) work differently, because they add latency to each search. Contextual Embeddings are instead a one-time cost of building the database. Lena should therefore budget the Claude calls as part of her indexing job. Prompt caching of the full documents makes that ingestion step practical.